**`@path` mentions in an eval prompt**

An `@path` mention in the body of `prompt.md` is not expanded into a file attachment during a Claude Code plugin eval. `claude plugin eval` passes the body to Claude exactly as written. If the task requires Claude to read a file, grant a tool for that in the `allowed_tools` field of the frontmatter:

```markdown
---
allowed_tools: [Read, Glob, Grep, Skill]
---
```